A researcher who writes analysis scripts with Claude Code would like to test a context-window forecast for one afternoon without installing it permanently. Token Weather, a mod in the anthropics/claude-code-playground repository, can be loaded for a single session. On Claude Code 2.1.287 or later, in a terminal, he runs:

```bash
git clone https://github.com/anthropics/claude-code-playground.git
cd claude-code-playground/claude-code/mods
claude plugin validate ./token-weather
claude --plugin-dir ./token-weather
```

The first two commands clone the repository and move into the parent of the mod's folder. The third checks the plugin. The last starts Claude Code with Token Weather loaded for that session only. From there he works as normal, and the band above the prompt updates after each turn.